`--with <components...>` makes the Claude Code command `claude plugin init` scaffold starter files along with the new plugin. It accepts `skills`, `agents`, `hooks`, `mcp`, `lsp`, `output-style`, or `channel`, and several can be listed together.

```bash
claude plugin init my-helper --with skills hooks
```

Claude Code validates what it wrote and prints `Created plugin "my-helper" at ~/.claude/skills/my-helper`. After that it prints the id the plugin loads as and the `claude plugin disable` command that turns it off.